**My shell already exports `ANTHROPIC_API_KEY`. Can I leave it there while pointing the `ant` CLI at Amazon Bedrock with a bearer token?**

Unset it first. `ANTHROPIC_API_KEY` takes precedence over the Bedrock region and can send the request elsewhere. The same goes for `ANTHROPIC_AUTH_TOKEN`, an `ant` profile (`--profile` or `ANTHROPIC_PROFILE`), Workload Identity Federation variables, and settings for other cloud platforms. Then `ant` reads the token from `AWS_BEARER_TOKEN_BEDROCK`:

```bash
AWS_BEARER_TOKEN_BEDROCK="your-bearer-token" \
  ANTHROPIC_BEDROCK_REGION=us-west-2 \
  ant messages create \
    --model us.anthropic.claude-opus-5-6 \
    --max-tokens 1024 \
    --message '{role: user, content: "Hello!"}'
```

Running `ant auth status` with that region should mark the `Bedrock` row `(active)`. Claude Opus 5.6 is a Covered Model, so meet its data retention requirement beforehand. For models numbered 4.6 or lower, which don't support the CLI's default API version `2026-10-21` on Bedrock, set `anthropic_version` to `bedrock-2023-05-31` in a request body on stdin.